**Where a Claude Tag gateway token's audience comes from**

The audience of the identity token that Claude Tag sends to your gateway is the address registered in the console. That value has to be a lowercase host starting with `https://` and nothing more, for example `https://gateway.example.com`. An organization Owner, or an admin holding full Claude Tag management permission, sets it: open admin settings, go to **Claude Tag** and then **Federated agent access**, find **Gateways**, and click **Connect a gateway**. The field that takes the host is **Gateway address**. A gateway here means the service you operate in front of your internal systems.